To pick out consultations with an advisor model when reading a Claude Managed Agents (beta) session's thread list, look at what each entry reports as its agent and its parent. Consultation threads descend from the primary thread and report the advisor model that the agent was configured with. In field terms, `parent_thread_id` points to the primary thread, and `agent` holds `{"type": "advisor", "model": ...}`.